An IT operations lead finds that a ticket and a markdown spec for the same change disagree, and nobody can say which one counts. Anthropic's AI-native SDLC playbook describes two configurations with a single source of truth.

In the first, the repo is the source of truth. The markdown artifacts are the authoritative record, and the legacy system references files within commits. The playbook says this can be one of the cleanest configurations for engineering-led organizations, as all records live in one tool with one timestamp authority.

In the second, the legacy system is the source of truth. Jira, ServiceNow or the requirements tool holds the authoritative record, and the markdown files are working copies. Claude reads the record at the start of the session and writes the outcome back through an MCP connector in the same session that produced the spec or the plan.